Creating agents, sessions, or environments on Claude Platform is limited to 300 requests per minute for an organization. Reading is allowed at four times that rate: retrieve, list, and stream calls can reach 1,200 requests per minute. Neither allowance is part of the Messages API rate limits. These two numbers are the create endpoint and read endpoint limits of Claude Managed Agents.